**What follows when `is_lost(response)` returns True**

`is_lost(response)` flags a `5xx` answer that can come after a refresh which actually took effect. A `503` missing `retry-after` or `"type": "error"` counts too. In Anthropic's Python refresh sample for Linked billing (Claude Platform OAuth, beta), a True result, or a transport error after the request went out, leads to one immediate resend of the same request, provided the 4-second deadline has not passed.

```python
if lost:
    if time.monotonic() - started > SECOND_REQUEST_DEADLINE_SECONDS:
        raise hold_error(connection_id, "A refresh got no usable answer.")
    try:
        response = httpx2.post(TOKEN_URL, json=request, timeout=REQUEST_TIMEOUT)
```